Open Cybersecurity Schema Framework (OCSF) events are one form in which you can store Security posture activities from the Compliance API Activity Feed on Claude Platform. For that case, Anthropic documents a mapping of the activities' fields to OCSF, titled "Map Security posture events to OCSF". It is relevant when adapting the sample Security posture detection rules, whose queries are written with Activity Feed field names such as `status`, `action` and `actor.type`.